**Which Zoom Phone endpoints have scopes without a suffix? I assumed every granular scope ends in admin or master.**

Not all of them do. The Zoom plugin for Claude, in the anthropics/knowledge-work-plugins repository, includes an OAuth skill reference at `partner-built/zoom-plugin/skills/oauth/references/granular-scopes.md` that maps Zoom API endpoints to granular OAuth scopes. For four Zoom Phone groups, Provider Exchange, Provision Templates, Reports and Routing Rules, it shows only scopes ending in `:admin` or `:master`. The Recordings and SMS groups are different: most of their endpoints also list a bare scope with no suffix, such as `phone:read:call_recording` next to `phone:read:call_recording:admin` and `phone:read:call_recording:master`. Among the Recordings endpoints, "Get call recordings" is the one without a bare form.